**Entering a Zoom meeting as participant or as host**

Which call a React Native app makes to enter a Zoom meeting depends on the user's role. The partner-built Zoom plugin for Claude, in the anthropics/knowledge-work-plugins GitHub repository, separates the two cases in its Meeting SDK lifecycle. A host starts the meeting with a ZAK, through `startMeeting`, while a participant comes in through `joinMeeting`, for which the lifecycle lists no ZAK. Either choice is followed by the native Meeting SDK UI and session running.